**Comparison: one Linked billing app, two ways of paying Anthropic**

Two companies each build an app for Linked billing, the Claude Platform OAuth feature through which customers link their organizations to an app that can then bill them for Claude API requests. Claude Platform OAuth is a Beta Service: its behavior can change, and it might not be suitable for production use.

The first company isn't invoiced. The second has invoiced billing, which means that Anthropic sends it invoices for API usage and it buys no prepaid credits.

| Stage | Without invoiced billing | With invoiced billing |
| --- | --- | --- |
| New app | Starts in testing | Starts in testing |
| Going live | Anthropic reviews the app | No review; live upon publishing |
| Domain | Proven, unless the organization's proven domains already cover the app | Nothing to prove |
| Homepage | Determines the app's domain | Not needed to publish |
| Redirect URI rule for publishing | Applies | Doesn't apply |
| Changing a live app's redirect URI | Domains are checked, and the app goes to review | Saved with **Save changes**; no domain check, confirmation or review |

The first row is the same for both companies. Invoicing makes a difference only once testing is over, and then in three areas: the act of publishing, the prerequisites for publishing, and the way edits to the live app are saved.

One prerequisite is absent from the table because invoicing doesn't remove it. The invoiced company can't publish until the app's client authentication is set up.

As a concrete case, a homepage on `app.example.com` doesn't cover a redirect URI on `auth.example.com`. The first company can move its homepage to `example.com` to cover both. The invoiced company can publish with that layout as it is, or with no homepage.